The MCP Infrastructure Working Group charter, which defines the group that builds and maintains the Model Context Protocol project's shared infrastructure and automation, had its initial draft recorded on 2026-09-22. That changelog entry named three Leads: David Soria Parra, Sambhav Kothari and Den Delimarsky. The charter listed David Soria Parra and Den Delimarsky with Anthropic and Sambhav Kothari with Bloomberg.